**Getting `400` `thread_unsupported_request`. Org has zero data retention. Fix?**

Remove `thread` from the request and send the full conversation to `/v1/messages` yourself. Message threads, which hold a conversation in memory on the server for a limited time, aren't eligible for zero data retention (ZDR). Under Legacy ZDR and under Enterprise Frontier Safeguards (EFS ZDR, in beta), the Claude API blocks some Messages API requests that include `thread` and answers them with that `400` error. A standard Messages API call that carries the whole conversation without `thread` is ZDR eligible under both arrangements.